**Pull request comments: "Swap model ID and run the comparison"**

This change points a Claude API app at a current model so the team can compare cost and accuracy against the older one. The system prompt and the request parameters are untouched. Changes are requested before any result is recorded.

**On the system prompt.** It still carries scaffolding written for the older model. Newer Claude models follow that kind of legacy instruction more literally, so a comparison made under this prompt can rank the models wrongly, and the swap can even make the app more expensive. Please run `prompt-audit`, the procedure for finding dated prompt content. It is cheap, it runs once, and it removes noise from every measurement that follows.

**On the request parameters.** The audit does not stop at prompt text. Legacy parameters corrupt later comparisons just as dated prompt content does. Check each one against the current API surface before collecting numbers that we plan to keep.

**On the `thinking` configuration.** This deserves the closest look, because old thinking settings have failed in two different ways:

1. In a measured migration, a dated budget-tokens shape was rejected outright at the field level. A probe confirmed the rejection on every current model, and no comparison could run until the setting was re-authored.
2. The period-correct form that does run everywhere produces no crash. It inflates cost.

A clean test run rules out only the first case. The second is the worse one, since nothing forces anyone to notice it, and the extra spend would end up in our results.

**Status:** blocked until the prompt and the parameters have both been audited.